`vault_ids` and `resources` sit side by side when a Claude Managed Agents (beta) session needs both GitHub MCP auth and a mounted repo. The vault listed in `vault_ids` contains the GitHub MCP OAuth credential, while the `github_repository` resource carries its own clone token. Python SDK, for an agent that already declares the GitHub MCP server:

```python
import os

session = client.beta.sessions.create(
    agent=agent.id,
    environment_id=env_id,
    vault_ids=[vault_id],
    resources=[{
        "type": "github_repository",
        "url": "https://github.com/owner/repo",
        "authorization_token": os.environ["GITHUB_TOKEN"],
        "checkout": {"type": "branch", "name": "main"},
    }],
)
```